**Role-based system prompts and financial analysis**

A role-based system prompt assigns Claude a specific role before it handles a request. The Claude documentation used as the knowledge base in the Claude Cookbook guide "Retrieval augmented generation" (July 2, 2024) compared this approach with a prompt that gave no specific role, using a financial analysis task. The version with a role produced analysis that was more detailed, more structured and more actionable. The comparison reflects the documentation and models of that time.